**"What did we decide last month?"**

Since his agency switched from Claude Enterprise, Darnell, a copywriter, has asked Claude in Chat to find the tagline they settled on in an earlier conversation, and it doesn't look through his old chats. He suspects the import failed.

The behavior is expected in Claude Desktop on 3P, the desktop app that sends model inference through a third-party provider. Chat-history search and nightly summaries aren't available in Chat, so Claude won't search a user's past chats there. Memory is still a feature, and it's stored on the device.

For details that Claude should always have at hand, Darnell can add text to a project's instructions, which apply to every session in that project, or to Global instructions under Settings > Cowork, which are included in every session.